**Query parameters of List Users**

The Claude API's beta List Users endpoint, `GET /v1/organizations/users`, takes five query parameters, and every one of them is optional. `after_id` and `before_id` are pagination cursors, `limit` sets the page size, `email` filters by a user's email address, and `roles[]` filters by organization role. A request with none of them is valid and lists the organization's members using the default page size of 20.